A trace turn in `traces/<id>_rep<k>.json`, the per-case conversation file of a `/claude-api build-eval` run, has a `role` (`system`, `user`, `assistant`, `tool_call` or `tool_result`) and `content`, with optional `thinking`, `name` and `attachments`. Each tool call and each result is a separate entry. Extended thinking is stored on the assistant or `tool_call` turn that it preceded.

```json
[
  {"role": "tool_call", "name": "get_quote",
   "content": "{\n  \"symbol\": \"AAPL\"\n}",
   "thinking": "Need the current price."},
  {"role": "tool_result", "content": "{\"price\": 187.42}"}
]
```